The `/sprint-planning` skill from the product-management plugin in Anthropic's anthropics/knowledge-work-plugins repository asks the user for five inputs:

- **Team**: who is on it and their availability this sprint.
- **Sprint length**: how many days or weeks.
- **Backlog**: what is prioritized, pulled from a tracker, pasted or described.
- **Carryover**: anything unfinished from the last sprint.
- **Dependencies**: anything blocked on other teams.